Anthropic's Claude Team plan includes all Claude Pro features. In its May 1, 2024 announcement, Anthropic listed this as "Everything in Pro" and named several of those features: priority access during high-traffic periods, early access to new features, greater usage rates, and more. These come alongside the Team plan's other features, such as administrative tools for managing users and billing.